**Metrics for the feedback-loop play**

Anthropic's AI-native SDLC playbook measures its feedback-loop play, in which Claude verifies its own work before a human sees it, with one leading indicator and two lagging ones. The leading indicator is the first-pass continuous integration (CI) success rate for agent-written changes, which the CI system already supports. The lagging indicators are review time per pull request, taken from pull request metadata, and the change failure rate, taken from an incident tracker. According to the playbook, review time should fall once the tests catch what reviewers used to catch.